**Non-standard programs in `/law-student:cold-start-interview`**

The `/law-student:cold-start-interview` skill in Anthropic's claude-for-legal law-student plugin has a path for users who don't match its standard options, such as a non-US law school, JD/LLM hybrid, dual degree, part-time evening program, self-study for a non-UBE (Uniform Bar Examination) state, a foreign-trained attorney preparing for a US bar, a visiting scholar or a PhD candidate auditing courses. Claude is told to invite a description in the user's own words, skip or adapt questions that don't apply, build the profile from that description, and flag which template fields were filled, adapted or left empty.